**`--system-prompt-file` and `--append-system-prompt-file` on self-hosted runners**

`--system-prompt-file` and `--append-system-prompt-file` are the flags that wrappers and `command` hooks on self-hosted runners must use when appending system prompt flags. Claude Code 2.1.281 (September 23, 2026) changed self-hosted runners to pass system prompts to Claude Code as private files instead of command-line text, so large prompts no longer fail the launch. A wrapper or `command` hook that appends `--system-prompt` or `--append-system-prompt` must switch to the file-based flags.